**Q: My mobile number has hit the limit on Claude accounts. One of those is an old account I never touch anymore. Can I free the number up for a new one?**

Yes, provided you know which email addresses belong to the accounts verified with it. A phone number can verify at most three Claude accounts. Log in to one of those accounts, such as the old one you no longer use, and contact Claude's Support team to ask for help unlinking your phone number from it. After Support unlinks the number, you can use it to verify a different account. The other route is to enter a different phone number that hasn't been used for verification yet.